# How to get an inline literature map from Claude

These steps produce a map of the debate in a set of papers, drawn by Claude directly in the conversation.

**1. Attach the material.** Claude needs either the papers themselves or one consolidated notes file, such as a PDF of your paper notes. Include as much of each paper as you can: its abstract, its claims, and whom it cites. The fuller the view of each paper, the closer the map stays to what those papers say, and the less it becomes a generic reading.

**2. Ask about agreement and disagreement.** The wording of the request decides the kind of map. Asking who agrees with whom and where the disagreements lie leads Claude to group papers by argument and to draw tension lines, the connections that mark where two camps disagree. For instance:

> Can you map out who's actually agreeing with who and where the real disagreements are? If I click into a group, give me the short version of what they've got and what they're missing.

A bare "organize these papers" tends to return a topic tree instead.

**3. Click to go deeper.** Any element of the map can be clicked, and Claude expands it. The map remains where it is and the detail appears underneath. Clicking a tension line, for example, brings up which papers are involved in that disagreement.

**4. Copy the picture if you need it.** Hover over the map to see options for copying it as an image.